**4,000 highly variable genes for resolVI**

The top 4,000 highly variable genes (HVGs) are all that remain in the spatial dataset when resolVI training begins in Anthropic's bio-research plugin. Selection works on the `counts` layer with the `seurat_v3` flavor, and it is part of step 1, data preparation, in the resolVI workflow of the plugin's scvi-tools skill. The function doing the selection is scanpy's `sc.pp.highly_variable_genes`.

```python
sc.pp.highly_variable_genes(adata, n_top_genes=4000, flavor="seurat_v3", layer="counts")
adata = adata[:, adata.var['highly_variable']].copy()
```